Tobiah scores short documentaries, and he is stuck at the start of a new film with no musical direction yet. He needs help with two things: finding sounds and coming up with ideas. He also wants the material to be free of royalties.

The Splice MCP Server, listed on the Claude marketplace, is aimed at this kind of work. According to Splice's listing, the server gives music creators access to discovery and ideation tools, and those tools draw on what the listing calls Splice's extensive catalog of royalty-free samples.

The listing describes a tool that fits each need. Describe a Sound, which is in Beta, searches the catalog through natural language. Create builds stacks of complementary sounds that, the listing says, can inspire a next project. Tobiah gets the server through the "Add to Claude" link on the listing.